The merged Claude Cowork and chat experience, announced by Anthropic on September 16, 2026, began its rollout on the Pro, Max, and Ultra plans. Anthropic said it would reach both existing and new users of those plans over the following weeks, in the Claude app on web, desktop, and mobile. Users did not need to enable it, since the announcement stated, "There's nothing to turn on."